**Q: I assumed the compaction trigger only counted the conversation, or maybe just uncached tokens. My system prompt is large and cached, so is it excluded?**

No, it counts. Compaction at a token threshold on the Messages API fires on the first request whose entire prompt has reached the trigger, and that total includes the system prompt, tokens read from the cache, and tokens written to the cache. Anthropic observed this on Claude Haiku 5.5 with the 5-minute cache and a breakpoint on the system prompt. Three extra sessions with a 22,000-token system prompt and a 50,000-token trigger confirmed that the system prompt is part of the count. A bigger system prompt therefore leaves less room for conversation before a summary is written.